**Q: `billing_policy`: beta header needed? Which one?**

Yes. Any Claude API request that sends `billing_policy` needs the Linked billing beta header, whose value is:

```text
user-profiles-billing-2026-10-01
```

The requirement follows that one field. A request that leaves `billing_policy` out doesn't need the header, even when it comes from a product that uses Linked billing. If your back end builds requests in a shared helper, one simple approach is to add the header in the same branch that sets `billing_policy`.

Linked billing lets your customers pay for the Claude usage in your product through their own Claude organizations, and it's available on the Claude API in beta.